**Review comments on a draft Claude Enterprise rollout plan**

The draft proposes how many organizations the company will run. In Claude Enterprise, an organization is the boundary around members, groups, settings, and data.

> "Sales gets its own organization so it can have its own spend cap and connector settings."

Remove this split. Separate spend caps, connector settings, or a stricter posture for one unit are handled with groups and roles inside one organization.

> "The subsidiary is on Microsoft Entra ID and the parent company is on Okta, so they get separate organizations."

Confirm one condition first. Distinct identity providers justify a split when they can't be joined into one shared sign-in. If they can't, the plan is right to run one organization per identity boundary, and it should allow for configuring each on its own.

> "We'll set up single sign-on once, then turn on provisioning everywhere."

Single sign-on (SSO) is needed per organization. Each one must have its SSO configuration in place before just-in-time (JIT) provisioning or directory sync (SCIM) is turned on.

> "If the structure turns out wrong, we'll merge or split next year."

The plan understates this. Nothing crosses the organization boundary, so a merge or a split is a full rebuild that disrupts the people affected. A split requires a second organization, domain verification sorted out across both, and re-provisioning of the members who move. Note also that adding a separate second organization later costs less than pulling apart one that was over-consolidated.